**Artifacts and closing a Claude account**

Artifacts that a Claude user wants to keep should be saved before the account is deleted or closed. A data export lists artifacts only as links, and those links can't be opened afterward. The export that Anthropic emails when a personal account closes does not include artifacts either. Saving one means opening it and then exporting or downloading it, if that option is available.